Juno, the Claude-based health assistant for chronic illness, is moving toward generative UI, meaning an interface that reshapes itself per condition. Examples given in Anthropic's case study are a period-tracking section for endometriosis and live blood pressure tied to energy for POTS. The reasoning is that a generalist app can only stretch so far. "The more that you do, the less useful the app becomes," said Juno co-founder and CEO Marshall Gould.